**Q:** We'd love to retire our manual Skill reviews now that Claude Enterprise can scan uploads in claude.ai and Claude Cowork. Does the scanner do the same job?

**A:** Keep the reviews. Skill content scanning is an automated check for signs of malicious behavior in custom Skills. Those signs include hidden code execution, transfer of your data to an outside service, and instructions that tamper with Claude's safeguards. If scanning is available to your organization, turn it on. It complements the manual review checklist but doesn't replace it, so reviewers should still read the Skill's files, test its scripts in a sandboxed environment, and complete the remaining steps before deployment.